`max_tokens` on Claude Haiku 5.5 covers thinking as well as the visible reply. If the limit in a Messages API request is small, the response can end with `stop_reason: "max_tokens"` before any text has been written. Two remedies exist: increase `max_tokens` so that thinking has room, or select a lower effort level with `output_config.effort`, the setting that controls how much Claude Haiku 5.5 thinks.